**What's the minimum I need to send to start a Managed Agents session?**

You need two body parameters. In the beta Claude API, you create a Managed Agents session with `POST /v1/sessions`, and the request must include `agent` and `environment_id`. The `agent` value identifies which agent the session uses. The `environment_id` is the ID of the environment that defines the container configuration for the session, and it must be 1 to 128 characters long. Other body parameters, such as `title`, `metadata` and `budget`, are optional.

A minimal body, with placeholders for your own IDs:

```json
{
  "agent": "YOUR_AGENT_ID",
  "environment_id": "YOUR_ENVIRONMENT_ID"
}
```